No error appears anywhere, yet a farm management assistant fails to tell the grower that the soil analysis is back. The history shows a blank reply from Claude, then the finished analysis, then Claude asking to wait again.

The analysis runs with async tools on the Claude Messages API, where a call is first answered with `status: "running"` and its outcome comes later as a late result. Claude ended its turn with an empty response, one whose `content` has no blocks, and the application stored it. The API accepts an empty response in `messages` with the late result after it, which is why nothing failed. Claude might then call `wait`, the tool for pausing until a result arrives, and not report the result.

Leave the empty response out of `messages`. When sending the outcome, remember that two results for one call need a response from Claude between them.